A coworking space's agent ends each month by writing an occupancy report. The automation fetches whatever files exist the instant the agent stops, then throws the job away. In testing, the fetch occasionally finds no report.

The cause is timing. In Claude Managed Agents (beta), a session that completes its work goes `idle`, but an output file written at the end of the last turn can take a few seconds more to appear in the session's file list. Deleting the session is permanent and erases the files it produced, so a report missed at that moment is lost.

The automation should wait on the file, not only on the status. After `idle`, it checks the file list until the expected report is there, downloads it, and only then calls `client.beta.sessions.delete(session.id)` in the Python SDK.